A `nil` error does not prove that request JSON survived a decode and re-encode in the Anthropic Go SDK. An explicit `null` can disappear if its field isn't a `param.Opt[T]` optional value. A key with no counterpart in the struct can be dropped, and so can a variant that the SDK doesn't know, for most unions.

```go
var tool anthropic.ToolUnionParam
if err := json.Unmarshal(raw, &tool); err != nil {
	panic(err)
}
out, _ := json.Marshal(tool) // may differ from raw
```

The cause is that these structs are meant for outgoing requests only. They are the parameter types, the ones with `Param` in the name, such as `ToolUnionParam` and `MessageNewParams`.